`web_search` and `web_fetch` serve agents on self-hosted Claude Managed Agents that have to research a topic or consult current documentation. They also let agents brought over from the hosted service hold on to the web access they had there. One condition rules them out: if search queries and URLs must stay under the operator's control, web access should come from the operator's own MCP server. Both tools are off by default on a self-hosted server.